PR Steward, the Claude Code feature for GitHub pull requests, doesn't start on a pull request that is a draft. The fix is to mark the pull request ready for review. If you want PR Steward to work on pull requests while they are still drafts, the option to look at is **Include your draft PRs**.